A freelance motion designer has been asked to make a short animated intro that matches a client's purple, night-sky slide deck. Sampling colors from screenshots by eye gives him slightly wrong shades, so he needs the exact values.

The client's deck uses Midnight Galaxy, a theme from the theme-factory skill in Anthropic's anthropics/skills GitHub repository. A theme there is a Markdown file that sets out colors and fonts, and this one defines a palette of four colors, each with a hex code:

```
Deep Purple  #2b1e3e
Cosmic Blue  #4a4e8f
Lavender     #a490c2
Silver       #e6e6fa
```

He enters those four codes as swatches in his animation project, and the intro then uses the same shades as the slides. The values come from `skills/theme-factory/themes/midnight-galaxy.md`.